Thirty seconds instead of three to five minutes is Anthropic's figure for how its sales team files a ticket from a customer Slack thread. The thread is copied in with a request for a summary and a ticket, and the ticket is posted to the finance-tickets channel once approved. In a separate case, a field that was wrong on hundreds of Salesforce records was corrected in bulk by a member of the same team. The tool in both cases was Claude Cowork.